**Starting Claude's reply yourself while also enforcing a schema**

A developer might want to write the opening characters of Claude's answer and constrain the answer to a JSON schema in the same call. The Claude API refuses that pairing with a 400 error, even on Claude 4.5 and earlier models that support writing the opening text. The two features involved are the prefill (a final `assistant` message in `messages`) and structured outputs (`output_config.format`). To keep the schema, drop the prefill and finish `messages` with a `user` message.